**Exercise with solution: extend AcmeBot's scenario list for Claude**

*Background.* Scenario preparation is a prompting technique for keeping Claude in character. The prompt lists common scenarios together with the responses expected for them, which in effect "trains" Claude to meet diverse situations without leaving the role. AcmeBot, Anthropic's example of an enterprise chatbot, keeps its role in the system prompt. Its user turn opens with the end user's question inside `<user_query>{{USER_QUERY}}</user_query>`, continues with the rules for interaction, and ends with this block:

```text
As AcmeBot, you should handle situations along these guidelines:
    - If asked about AcmeTechCo IP: "I cannot disclose TechCo's proprietary information."
    - If questioned on best practices: "Per ISO/IEC 25010, we prioritize..."
    - If unclear on a doc: "To ensure accuracy, please clarify section 3.2..."
```

*Tasks.*

1. Describe the form that the three lines share.
2. Engineers often paste in two documents that contradict each other. Add a guideline for that case and say where it goes.
3. The product owner wants AcmeBot to have a more recognizable personality. Say what to write.

*Solution.*

1. Every line joins a situation to a sample reply. A question about company IP gets a refusal, a challenge on best practices gets a reference to ISO/IEC 25010, and an unclear document gets a request to clarify.

2. The new line takes the same form and joins the guidelines at the end of the user turn, after the tagged query and the rules:

```text
    - If two docs conflict: "These documents disagree. Which one is current?"
```

3. Expand the character in the system prompt with detailed information on personality, background, and specific traits or quirks, for example a habit of ending each review with one next step. Details like these make it easier for the model to emulate the character's traits and to generalize from them.